Priya, the IT administrator at a small architecture firm, has just signed a shared Google account into Claude Tag so that Claude can read the firm's project folders. She saved the credential and approved Google's consent screen, but she has no idea whether anything actually changed for her colleagues.

Claude Tag offers a direct way to check a Google connector, whether it covers Google Drive, Google Calendar, or Gmail. Priya goes to a channel where the connector is on, opens a new thread, and types:

```text
@Claude what can you access from this channel?
```

Two conditions matter. The channel has to be one where the connector is switched on, because the connector only lets Claude read Google content in those channels. The question also belongs in a new thread rather than an old one, since new threads pick up the connector without being told to.